**Q: The `pyvar-regulatory` skill covers the output floor and Pillar 2, not just Basel ratios, correct?**

Correct. According to the Claude marketplace listing for the Pyvar Regulatory plugin, which includes the `pyvar-regulatory` skill, the skill's 30 regulatory-capital functions cover these areas:

- Basel III/IV ratios and the output floor
- ICAAP/SREP Pillar 2
- FRTB
- MiFID II
- EMIR/SFTR
- AIFMD/UCITS/Solvency II
- CRR2 buffers

The output floor is listed together with the Basel III/IV ratios, and Pillar 2 is listed with ICAAP/SREP. This skill description is more detailed than the plugin's headline summary, which names EMIR and Solvency II but leaves out SFTR, AIFMD and UCITS. The skill runs these functions on the live pyvar.com API.